**Unused text and oversized images**

A Claude API request may carry prompt sections that the current task never draws on, or images at a higher resolution than the task requires. Both are input the model reads without need. Removing the unused sections and matching image resolution to the task are the remedies, and both fall under trimming input tokens. Check the outcome on an eval, a test of the workload's results, before keeping either change.